Async tools are unavailable in the Message Batches API, and so are five parameter uses: `stream`, `speed`, `fallbacks`, `server_timeout_minutes` and `max_tokens: 0`. Outside these exceptions, batch requests support nearly all features of the Messages API, most beta features included. Server tools such as web search and code execution, for instance, work in batch requests.